A regional bus operator already runs its own servers and is weighing where a timetable-checking agent should live. Its engineer wants to know who holds an agent's working data in each setup, and whether that changes the retention status.

For Claude Managed Agents, Anthropic's pre-built agent harness in beta, it changes in exactly one case. The product is generally not eligible for Zero Data Retention (ZDR), because sessions are stateful. The single exception is self-hosted Claude Managed Agents under Legacy ZDR. In that arrangement the whole Managed Agents service runs on the operator's infrastructure, and the operator stores the conversation history, sandbox state, and outputs itself.

The engineer should keep two similar names apart. A self-hosted sandbox is an environment option for where sessions run, while the ZDR exception names the self-hosted service. The exception concerns ZDR only; Managed Agents remains not eligible for HIPAA.